**Q: A competitor is running an ad that says their product beats ours. How does Anthropic's ip-legal triage skill look at something like that?**

In the claude-for-legal repository, the ip-legal plugin's infringement-triage skill handles a competitor's comparative ad, or a claim about product attributes, in its trademark mode. It tells Claude to apply Lanham Act § 43(a), 15 U.S.C. § 1125(a), and work through five elements: materiality, falsity or misleading nature, deception, commercial speech, and injury. Claude is also told to flag whether the statement is literally false, implicitly false, or puffery. That sorting matters because puffery is not actionable. The triage also notes what substantiation evidence the claimant has or needs. The result is a flag list for attorney review, not a finding.